**Checking a GitHub plugin marketplace from the command line**

To see from a shell whether the `main` branch of `example-org/example-marketplace` would synchronize into claude.ai, send the repository URL and branch as JSON, with a version header and a Bearer token:

```bash
curl https://api.anthropic.com/v1/organizations/plugin_marketplaces/validate_repository \
  -H 'Content-Type: application/json' \
  -H 'anthropic-version: 2026-10-21' \
  -H "Authorization: Bearer $ANTHROPIC_API_KEY" \
  -d '{"repository_url": "https://github.com/example-org/example-marketplace", "ref": "main"}'
```

The token must be a Claude Enterprise organization's Admin API key scoped to `read:plugins` or `write:plugins`. The command calls the Plugins API endpoint Validate Plugin Marketplace Repository.